**I know `messages->create` well. What changes in my PHP code when I switch to streaming?**

Two things change: the method name and the way you consume the result. In the Anthropic PHP SDK, `createStream` is called like `create`, with `maxTokens`, `messages` and `model`, and the response arrives over Server-Sent Events (SSE). You iterate over the events with `foreach`:

```php
use Anthropic\Messages\Model;

$stream = $client->messages->createStream(
    maxTokens: 1024,
    messages: [['role' => 'user', 'content' => 'Write a short poem about rain.']],
    model: Model::CLAUDE_OPUS_5_6,
);

foreach ($stream as $event) {
    echo $event->type . PHP_EOL;
}
```

This loop prints the type of each event. One condition applies: streaming requires an HTTP client that returns the response body incrementally. If Guzzle is the PSR-18 client that the SDK discovers, the SDK configures it for streaming automatically.